An admin tool with a remove button for Agent Skills was protected under the Claude API's `skills-2025-10-02` beta, where a Skill with remaining versions could not be deleted and the API answered with a 400 error. Migration ends that protection, and the tool must add its own check. Whether the SDK call goes through `client.beta.skills` or `client.skills`, every version disappears with the Skill in one call. The endpoint behind this behavior is `DELETE /v1/skills/{skill_id}`, sent without the beta header.